For structured data, getting the position of PDF text along with the text itself is essential, according to the REFERENCE.md of the pdf skill in anthropics/skills. From the command line, an XML file holding precise bounding-box coordinates for every text element can be produced with the poppler-utils tool pdftotext by adding its `-bbox-layout` option, followed by the input PDF and the output file name.

```bash
# XML output with coordinates for each text element
pdftotext -bbox-layout document.pdf output.xml
```